**Running mod setup before the first prompt**

Some work in a Claude Code mod has to be done before anyone types a prompt, such as adding a slash command. The event that fires at that moment, and fires once more after every reload of the mod, is `session.start`. A handler for it keeps normal startup intact by ending with `return next(e)`, which forwards the event. Claude Code v2.1.287 or later is needed for mods.

```javascript
on('session.start', async ($, e, next) => {
  await $.command.register({
    name: 'tally',
    description: 'Show how many tool calls Claude has made',
  })
  return next(e)
})
```